In the Cowork side panel of Claude in Chrome, "Manually approve" mode keeps a check on sensitive actions. Claude still asks the user before steps like downloading a file or entering sensitive information into a page. Beyond those checks, some actions are blocked regardless of the permission mode, so switching from Manual to "Automatically approve" or "Skip all approvals" does not make them available.